**Allowing or blocking hosts for Claude Tag sessions**

Requests made in Claude Tag sessions can be allowed or blocked through a Bundle Domain, an entry on a Bundle that takes effect in sessions able to use that Bundle. If the environment is Anthropic-hosted, such an entry has no effect on Claude's fetch tool, or on API requests and Git operations on GitHub. Anthropic's beta Organization API creates the entry with Create Bundle Domain, `POST /v1/organizations/claude_tag/bundles/{bundle_id}/domains`. A `GET` to that path, List Bundle Domains, shows the Bundle's allowed and blocked hosts, sorted newest first by `created_at`.